**Human Resources plugin for Claude Cowork**

The Human Resources plugin for Claude Cowork is built to streamline people operations. Its scope covers five areas of work: recruiting, onboarding, performance reviews, compensation analysis, and policy guidance. The plugin also aims to help teams maintain compliance and keep running smoothly. It comes with skills that are invoked by name, including /org-planning and /people-report.